**The `SCORE` and `PASS%` columns**

`SCORE` and `PASS%` are the columns that the `claude plugin eval` summary table shows when a Claude Code plugin eval runs only one arm. An arm is one set of a case's runs, made with the plugin loaded or without it. The two columns take the place of `WITH`, `W/OUT`, and `Δ`, which appear when both arms run. Passing `--ablation none` is one way to get this single-arm table:

```bash
claude plugin eval . --case <case-name> --runs 1 --ablation none
```